Take an event from May 2025 and ask where it falls for Claude Haiku 4.5. It lands after Feb 2025, the point through which the model's knowledge is most extensive and reliable, which is called the reliable knowledge cutoff. It lands before Jul 2025, which is the training data cutoff. The two dates are separate specifications of Claude Haiku 4.5, and the reliable one is the earlier of the pair.